**Our status bar has space for maybe one line. Full reasoning summaries from Claude Sonnet 5.6 are far too much text for it. Is there something more compact?**

Thinking titles fit that case. Set `display: "titles"`, and Claude Sonnet 5.6 can stream short titles that say what it's working on, which your interface can show as progress.

Two conditions apply. Thinking titles are a beta feature, available on Claude 4 and later models. They also replace the thinking summary instead of accompanying it, so a request that asks for titles gives up the summary. If another part of your product displays the summary text, decide which of the two matters more for that request.